A lead whose last activity happened under 24 hours ago has already been touched today, so it loses points through a recency penalty. At the other end, email replies, opens and site visits in HubSpot count toward engagement only if they fall within the last 30 days. Those two measures, together with company fit and urgency, form the four-dimension model that the lead-triage skill in Anthropic's small-business plugin applies to each inbound lead.